# Why a remote server fix reaches some SSH hosts late

A fix shipped in a Claude Desktop update may arrive at an SSH host as much as 30 days late. This happens in Claude Desktop 19.28495.1 or later when a session on the host has a scheduled job, a background task, or a `/loop`. In that case the app delays a step it would otherwise take on connecting after an update that includes a new remote server: replacing the host's remote server, which also ends the idle Claude Code engines there.